A code reviewer at a pet-adoption site paused on a one-line Python change. It labels each chat with Claude so that staff can group related requests in monitoring:

```python
client.with_options(open_telemetry={"conversation_id": "conv_42"})
```

The site's client was built with a `tracer_provider` (the OpenTelemetry object that its spans go through) and a `traces` setting, and this line would drop both for the labelled call. In the Anthropic Python SDK, overriding `open_telemetry` through `with_options()` replaces the whole option; the new dict is not merged with the old one. The corrected version starts from the client's current value:

```python
message = client.with_options(
    open_telemetry={**client.open_telemetry, "conversation_id": "conv_42"}
).messages.create(
    model="claude-opus-5-6",
    max_tokens=1024,
    messages=[{"role": "user", "content": "Hello, Claude"}],
)
```

Unpacking `client.open_telemetry` carries the existing settings into the copy, and `conversation_id` is added beside them.